**Confirming that Claude Code's screen reader mode is active**

To check whether the Claude Code CLI started in screen reader mode, read or listen to the opening line of the session, which states that the mode is on. The mode can be enabled by a flag, an environment variable, or the settings file. From Claude Code v2.1.206 onward, the opening line takes one of these forms:

```
[Screen Reader Mode: on via flag]
[Screen Reader Mode: on via env]
[Screen Reader Mode: on via settings]
```